# Checklist: Claude Code work that runs while you are away

Before leaving Claude Code work to run unattended, go through these four checks.

**Routine start time (cloud sessions).** A routine scheduled exactly on the hour can start several minutes late. The Claude Code 2.1.283 release (September 25, 2026) changed new routine schedules to default to a few minutes past the hour and added a note about the delay. Keep that default when the start time matters.

**Artifact watches.** Find out how each watch began. Version 2.1.283 set a watch that was armed automatically to end after 3.5 hours with no activity, a change that did not cover watches you asked for. Publishing the artifact or watching it again re-arms the watch.

**Remote Control folder trust.** Start `claude remote-control` while you are still at the terminal. Claude Code 2.1.284 (September 28, 2026) improved the command so that, in a folder you have not trusted yet, it asks for workspace trust on the terminal instead of exiting. Someone has to answer that prompt there.

**Self-hosted runner git.** If lifecycle hooks run git, review what 2.1.283 changed for them:

- A repository's Git LFS `pre-push` hook is skipped.
- A writable system `core.hooksPath` is ignored.
- Commits are not signed without `--configure-git`.

Under Anthropic-managed git, the same release changed how `GIT_SSL_CAINFO` and `GIT_SSL_NO_VERIFY` are handled. The runner's own git always verifies Anthropic's git route, and warning lines say what applies where.